**Code Review: research preview compared with general availability**

Anthropic's changelog entry for the general availability of Code Review describes the release under three labels: faster, better findings, and tunable.

| Topic | Research preview | General availability |
|---|---|---|
| Review time | About 20 minutes | 6 to 10 minutes for most reviews |

Review time is the comparison that Anthropic gives in numbers, and the company puts the improvement at about 3x faster.

The claim about findings, meaning the reports that Code Review writes about bugs, comes without a figure. Anthropic says that Code Review finds more of the bugs that matter and that the findings are clear and concise. By Anthropic's description, a finding covers three things in a few sentences: what the problem is, what triggers it, and what the fix is.

"Tunable" refers to the review level, a setting that admins choose separately for each repository. The three levels are Quick, Standard and Deep, with Standard as the default, and the choice is made from the Review level menu in that repository's Code Review settings.

Getting started with the generally available version is also an admin's job. In a Claude Team or Enterprise organization, the admin turns on Code Review in Claude Code settings, installs the GitHub App, and then selects repositories.